With `--tunnel-id`, you name the tunnel that `setup init` should attach to; IDs have the form `tnl_...`, and the value is also read from `TUNNEL_ID`. `setup init` is part of the setup component for MCP tunnels on Claude Platform (research preview). The flag has no default. Leaving it out creates a new tunnel, except on a re-run where the output already holds a tunnel ID, which is then reused.

```bash
docker compose run --rm setup init --api-url="$API_URL" --output=dir:/path --tunnel-id="$TUNNEL_ID"
```